`AnthropicClient` is the class in the Anthropic C# SDK through which code reaches Claude's Message Batches API. An instance can be built with a target-typed `new()` and no arguments. Batch operations then sit under its `Messages.Batches` member, which carries `Create` for submitting a batch, `Retrieve` for fetching its current state and `ResultsStreaming` for reading its results.

```csharp
using Anthropic;

AnthropicClient client = new();
// batch calls: client.Messages.Batches.Create / Retrieve / ResultsStreaming
```